**The service that consumes our output reads every key from the top level of the JSON. Can I still share common fields between Java classes for Claude structured outputs?**

Yes, through inheritance. For structured outputs, the Claude Java SDK derives a JSON schema from your class, and a subclass produces flat JSON: inherited fields sit beside the subclass's own fields.

```java
static class Base {
    public String a;
}

static class Derived extends Base {
    public String b;
}
```

A schema derived from `Derived` gives output shaped like this:

```json
{
  "a": "hello",
  "b": "world"
}
```

No sub-object represents `Base`, so your consumer finds `a` and `b` at the same level. Holding the shared class as a field instead (composition) would nest its properties under that field's name. Declare both classes as top-level or `static` nested classes, because Jackson can't instantiate non-static inner classes.